An IT lead at a design agency wants employees to bring over chats from the agency's claude.ai workspace and from nowhere else. So far she has relied on an email asking people to pick the right account. The agency runs Claude Desktop on third-party (3P), with its own inference provider.

She can enforce the rule in the managed configuration by listing the permitted claude.ai organizations in `allowedOrganizationUuids` under `claudeAiImport`. With that list in place, users can import only by signing in to claude.ai, and only from a listed organization. A sign-in to any other organization or to a personal account is refused. The setting also turns off the import wizard's options to import from a file or from earlier sessions on the computer. It has no effect on the automatic import of earlier third-party sessions, and the wizard itself still needs `enabled` set to `true`.